# Memo to a platform team: rolling out Claude structured outputs across clouds

**To:** Platform engineering
**Re:** Where our JSON extraction jobs can run, and on which models

Our jobs will use structured outputs, the Claude feature that takes a JSON schema along with the request. You asked whether this choice ties us to one provider or one model tier. It does neither.

The feature has stable status everywhere it is offered:

| Provider | Offering |
|---|---|
| Anthropic | Claude API |
| AWS | Amazon Bedrock, Amazon Bedrock (bedrock-runtime), Claude Platform on AWS |
| Google Cloud | Claude Models on Google Cloud (Anthropic managed), Claude Models on Google Cloud (Google managed) |
| Microsoft | Microsoft Foundry |

Within the three families our jobs draw on, these model IDs are supported:

- **Haiku:** `claude-haiku-5-5`, `claude-haiku-4-5-20251001`
- **Sonnet:** `claude-sonnet-5-6`, `claude-sonnet-5-5`, `claude-sonnet-5`, `claude-sonnet-4-6`
- **Opus:** `claude-opus-5-6`, `claude-opus-5-5`, `claude-opus-5`, `claude-opus-4-8`, `claude-opus-4-7`, `claude-opus-4-6`, `claude-opus-4-5-20251101`

Please copy the IDs exactly, including the date suffixes on `claude-haiku-4-5-20251001` and `claude-opus-4-5-20251101`.

For the architecture diagram's data notes, here is what the feature retains. The prompts we send and the outputs Claude returns are not stored. One item is cached, the JSON schema, and it stays for at most 24 hours counted from its most recent use. Zero data retention (ZDR) eligibility for structured outputs is listed as qualified, and Covered Models are subject to restrictions, so the note should state both conditions and not describe eligibility as unconditional.